An outdated copy of Claude Desktop, a corrupted extension file and too little disk space are the three things to rule out when installation fails. Updating to the newest version handles the first, re-downloading the file handles the second, and confirming sufficient storage handles the third. These checks address a desktop extension, Claude Desktop's packaged form of a local MCP server, that won't install.